An aquarium-care assistant on `claude-opus-5-5` mixes the app's own dosing tools with server and MCP tools. A turn breaks off, no usable token exists, and the developer wants to follow up with "carry on."

Because the app enables Resumable Messages (beta, header `resumption-2026-10-08`), the turn needs four edits before the request goes out:

1. Open the new `user` message with one `tool_result` per `tool_use` block, leaving out skipped calls. If the turn ended in a refusal, don't run the calls; send error results.
2. Delete any `server_tool_use` or `mcp_tool_use` block that lacks a result and isn't skipped.
3. Delete any `connector_text` block that is followed by neither a tool call nor a `fallback` block.
4. If Claude should read the unfinished text, paste it into a `text` block that closes the `assistant` message.